"How far along is everyone with their Claude courses?" A learning coordinator at an engineering consultancy gets this question from her director each month, and until now she has been messaging colleagues one by one for updates.

A beta Organization endpoint in the Claude API gives her the answer in one place:

```
GET /v1/organizations/academy/enrollments
```

The call lists the Academy Enrollments belonging to the organization's members. An Academy Enrollment pairs one member with one Claude Academy course and shows that member's progress in it. Because each entry covers a single course, a colleague taking three Claude Academy courses shows up through a separate enrollment for each, and the coordinator can build her monthly summary from the list.